**Typing text seems harmless compared with clicking buttons. Why would I need a person to approve it on a model-driven desktop?**

Typed text can be a command. On a desktop driven by the Anthropic TypeScript SDK's beta computer toolset (`computer_toolset_20260801`), whatever is typed runs as a command when a terminal, a run dialog or a launcher is focused. Screen content can also try to make the model type into the wrong window.

Gate typing with `confirm`, the callback asked before each call runs, where only `true` approves. The `BetaAbstractComputerToolset20260801` constructor requires it while `type`, `key` or `hold_key` is enabled. Cover clicks, scrolls and drags that carry `text` as well, because that field can press any key. Show the approver the tool and its input with invisible characters escaped.